**Claude Code 2.0.24 to 2.0.31 compared by platform**

Many changes in these releases of Anthropic's Claude Code applied to only one operating system, cloud provider or client.

| Platform | Change | Version |
|---|---|---|
| Linux and Mac | Sandbox mode released for the BashTool | 2.0.24 |
| macOS | Hint to run `security unlock-keychain` on API key errors with a locked keychain | 2.0.30 |
| Windows | Native installation switches modes with shift+tab instead of alt+m | 2.0.31 |
| Bedrock | `awsAuthRefresh` output displayed when auth is required | 2.0.24 |
| Vertex | Web Search on supported models | 2.0.31 |
| Claude Code Web | Web -> CLI teleport supported | 2.0.24 |
| VS Code | `respectGitIgnore` configuration for including .gitignored files in file searches, defaulting to true | 2.0.30, listed again in 2.0.31 |

Several rows carry conditions. The shortcut change was stated for the native installation on Windows. Web Search on Vertex reached supported models only. The sandbox release named Linux and Mac, and Windows was not part of it.

Two further entries in 2.0.30 named no platform. One added `allowUnsandboxedCommands`, a sandbox setting that disables the dangerouslyDisableSandbox escape hatch at policy level. The other dropped support for custom ripgrep configuration, which fixed a problem where Search returned no results and config discovery failed.